After moving his team to Claude Code's native install, tech lead Olu found old npm copies on several Macs, Linux machines and Windows laptops. Multiple installations can cause version mismatches or unexpected behavior, so he wants only the native one left on each computer.

Two kinds of npm install need different removal steps. The npm global install is uninstalled through npm:

```bash
npm uninstall -g @anthropic-ai/claude-code
```

The legacy local npm install is a folder to delete. On macOS and Linux:

```bash
rm -rf ~/.claude/local
```

In Windows PowerShell:

```powershell
Remove-Item -Recurse -Force "$env:USERPROFILE\.claude\local"
```

If `npm uninstall -g` fails with a permission error on macOS or Linux, Olu can put `~/.local/bin` first in PATH so the shell finds the native `claude` before the npm one.